**`plugin`, `project` and `dynamic` in `McpServerProvenance.source`**

Three `source` values in the TypeScript Agent SDK's `McpServerProvenance` (Agent SDK v0.3.274 or later) map to specific ways of defining an MCP server. `plugin` marks a server that a plugin provides, and its `name` takes the scoped form `plugin:<plugin-name>:<server-name>`. `project` is what a server defined in `.mcp.json` reports. `dynamic` covers servers the application passes in the `mcpServers` option, except in-process SDK servers, which report `sdk`.